`schedule` is the field of a Claude Managed Agents deployment (beta) that sets when runs fire. It takes a cron `expression` and an IANA `timezone`, and minute-level granularity is the finest available. This value fires at 8:00 PM on Fridays, New York time:

```json
{"type": "cron", "expression": "0 20 * * 5", "timezone": "America/New_York"}
```